# How values are typed in a Claude Desktop on 3P profile or registry policy

Claude Desktop on third-party (3P), the setup that uses third-party inference, can take its managed settings from a macOS plist or a Windows registry policy. Both sources accept a string for every key, including keys whose documented type is a boolean or an array. A native boolean or integer works as well: `<true/>`, `<false/>`, or `<integer>` in a profile, and `REG_DWORD` in the registry. Those native forms are what the app's own export produces. The Linux file and a bootstrap response (configuration fetched from your bootstrap server) take JSON values instead.

**Scalar types**

| Type | String form | Example |
| - | - | - |
| string | Plain text | `vertex` |
| enum | One value from the key's entry in the configuration reference | `gateway` |
| boolean | `"true"` or `"false"`, or `1` / `0` | `"true"` |
| integer | Decimal | `"3600"` |
| number | Decimal | `"0.85"` |

**Structured types** are JSON documents encoded as one string:

* A string array: `["claude-sonnet-5","claude-opus-5"]`
* An enum array, limited to the listed values: `["userPrompts","toolDetails"]`
* An object mapping names to values: `{"X-Org-Id":"team1"}`
* An object with the fields that its reference entry defines, as `inferenceIdpOidc` has
* An array of objects, as `managedMcpServers` takes

On Windows, the string type to use is `REG_SZ`, and each value belongs immediately under the policy key, `HKLM\SOFTWARE\Policies\Claude` for the machine or `HKCU\SOFTWARE\Policies\Claude` for the user. Anything placed in a subkey goes unseen, because the app never reads subkeys. For boolean and integer keys only, `REG_DWORD` is an accepted alternative, and the app reads it as its decimal value.